How does a session in the Claude Managed Agents beta gain one more tool while keeping the ones it has? The developer fetches the session with a `GET`, extends the tools list found there, and submits the entire list in a `POST` once the session is `idle`. All three steps are needed because `sessions.update()` handles a provided array as a full replacement. Settings travel with the list too: losing a custom tool's `permission_policy` or the toolset's `default_config` and `configs` means an `always_allow` policy and web tools that are active again.